Aiko is a QA tester at a language-learning startup. She is preparing test cases for looking at only a few lines of a long stored notes file, and she needs to know how a partial look is expressed.

The memory tool in the beta Messages API of the Claude Platform has a `view` command, typed `BetaMemoryTool20250818ViewCommand`. Its `path` string points to a directory or a file to view. Its optional `view_range` is a line range for viewing specific lines, given as an array of numbers with `minItems: 2` and `maxItems: 2`, so exactly two numbers.

```json
{"command": "view", "path": "<path to the file>", "view_range": [10, 20]}
```

A range with one number or three does not fit the schema, which gives Aiko two invalid cases to test. Leaving `view_range` out is valid because the field is optional.